**Q: What does benchmark mode in skill-creator measure? And am I right that I can keep the results in my own systems, like CI?**

You are right about the results. Anthropic says your evals and results stay with you: you can store them locally, integrate them with a dashboard, or plug them into a CI system. Benchmark mode, announced on March 3, 2026, runs a standardized assessment using your evals, the tests that check Claude does what you expect for a given prompt. It tracks three things: eval pass rate, elapsed time and token usage. You can run it after model updates or while you iterate on the Agent Skill itself.